**The `max_tokens` stop reason and async tools**

In the Claude Messages API, `max_tokens` is a stop reason that ends an async tool loop early. An async tool loop runs slow tools in the background and sends Claude their results later, on models that support async tools. Because `max_tokens` can end that loop, the application needs its own handling for the value. Anthropic's example loop reports the case by printing this line:

```text
Claude stopped early: max_tokens
```

The fix for that program is to raise the `max_tokens` setting in the loop and run it again.